**Base URL for the Zoom Virtual Agent API is `https://api.zoom.us/v2`, right? And where's the OpenAPI spec?**

Yes, that base URL is correct. The Virtual Agent reference in the Zoom plugin for Claude (a partner-built plugin in the anthropics/knowledge-work-plugins repository on GitHub) gives `https://api.zoom.us/v2` as the base URL, and the endpoint paths it lists are relative to it. The canonical OpenAPI JSON is published on the Zoom API Hub at https://developers.zoom.us/api-hub/virtual-agent/methods/endpoints.json.

Joining the base URL to a path gives the full request address. For the surveys report, that is:

```
GET https://api.zoom.us/v2/virtual_agent/report/surveys
```